**Decision guide: which addresses matter for your Claude deployment?**

Start with where your API requests are sent, then consider whether Anthropic calls your systems.

**You call the Claude API directly, or use Claude Console or claude.ai.** Your network connects to Anthropic's inbound IP addresses. Allow them if outgoing traffic is restricted. For Claude Console and claude.ai they aren't the whole list, because both products load resources from additional hosts. One example is the hCaptcha browser check at sign-in, which needs `hcaptcha.com` and `*.hcaptcha.com` and can cause a failed sign-in when blocked.

**You use Claude Platform on AWS.** API requests go to an AWS endpoint:

```text
aws-external-anthropic.{region}.api.aws
```

Put your workspace's AWS region in place of `{region}`. The name resolves to AWS IP address ranges, so Anthropic's inbound addresses aren't relevant to these requests.

**You use Claude Models on Google Cloud (Anthropic managed).** The destination is `claude.googleapis.com`, a Google Cloud gateway that passes requests on to Anthropic. Here too, Anthropic's inbound addresses don't apply to API requests.

**Anthropic connects to something you run.** This involves the outbound addresses, the ones Anthropic sends from. Act only if a firewall or IP allowlist limits connections from Anthropic services, MCP connectors being one example. With no such restriction there is nothing to configure. Expect gaps in the fixed ranges on some platforms: on Claude Platform on AWS and some other clouds and regions, certain calls arrive from unlisted addresses that can change. On Claude Platform on AWS, OpenTelemetry trace deliveries also come from other, changeable addresses.